"Immersion" is a long-standing requirement for developers at Epic, the company behind MyChart. Developers go on-site, in person, and spend time at the elbow of clinicians and staff. The goal is to understand workflows step by step, including where the software fits and where human interactions take place. Seth Hain, Epic's SVP of R&D, described the practice to Anthropic as part of the first layer of building trust in AI in a clinical setting.